**I'm coding a cost estimator for the Claude API. Do pricing modifiers override one another, or should I apply several to the same request?**

Apply them together. Prompt caching multipliers stack with the Batch API's 50 percent discount and with data residency pricing, which is the 1.1x multiplier for US-only inference on Claude 4.6 and later models. When a request uses fast mode, start from the fast mode price and apply the caching multipliers and the data residency multiplier on top of it. On Claude Opus 5.5, fast mode input is $8 per million tokens, so US-only inference brings it to $8.80.

Your estimator should reject fast mode combined with batch, since fast mode is not available with the Batch API. It should also look up the cache read multiplier per model.